**Q: I read that SEP-2575 made MCP stateless. So there's no state anywhere in the protocol now, right?**

Not quite. SEP-2575, "Make MCP Stateless" (created 2025-06-18, status Final), makes the Model Context Protocol stateless *by default*, which is a weaker claim than fully stateless. The exception is SSE streams. Depending on how you define a "request," both client-initiated and server-initiated SSE streams tend to carry several requests within the context of one stream. The design limits that complexity in two ways: each such stream is confined to a single HTTP request, and using one is optional. You take on the extra complexity only when your situation calls for it. SEP-2575 is a historical record of the accepted design, so check the current MCP specification for authoritative requirements.